Devon manages paid media at a small agency, and his clients are spread everywhere: a dentist buys search ads, a fashion label advertises on social apps, and a kitchenware brand sells through large online retailers. Before adopting any tool that works inside Claude, he needs to know whether it reaches all of those places. The Adspirer Advertising Agent, a plugin in the Claude marketplace, names eight advertising platforms that it can run from Claude. They are Google Ads, Meta Ads (covering Facebook and Instagram), TikTok Ads, LinkedIn Ads, Microsoft Advertising (Bing), Amazon Ads, Walmart Connect and ChatGPT Ads. For Devon, Google Ads and Microsoft Advertising could serve the dentist, Meta and TikTok the fashion label, and Amazon Ads and Walmart Connect the kitchenware brand. All eight are reached through Adspirer's hosted MCP server.